**When the full `SKILL.md` body enters context**

Once a model judges that a skill is relevant, the skill is activated and the complete body of its `SKILL.md` file is loaded. Until then, the model has seen only the skill's name and description. Staying below 5000 tokens is the recommendation for that body. Agent Skills calls this stage the instructions, or tier 2 of its progressive disclosure loading strategy.